Certificate renewal has to keep running on a Claude Enterprise MCP tunnel marked "This is a beta tunnel" for as long as the tunnel waits to be replaced. Its server certificate expires after 90 days. Check that renewal runs on the old install, whether that install is deployed with Helm or with Docker Compose, since the old tunnel must stay working until the new one takes over.